**Once Claude Code sped up coding at Doctolib, the delivery bottleneck was gone, wasn't it?**

No, it moved. Anthropic's case study says that after writing code got faster at Doctolib, the hard part became everything around it: reviewing each change with the care healthcare software demands, checking it for privacy and security risk, and confirming that it behaves once shipped. Those checks protect 580,000 health professionals and their patients, so skipping them was never an option, yet running every check on every change by hand was not realistic. Nicolas Klarman, Staff Engineer at Doctolib, stated the aim: "Our goal is to implement comprehensive checks that humans cannot consistently perform due to time constraints."